Spending less per attempt can leave the cost of each solved task unimproved when the number of solves falls in proportion. Anthropic measured this pattern in coding runs on the Claude API, where many attempts were truncated and few of the truncated ones ended in a solution. The setting responsible was a tight `max_tokens`, the output cap on a request, so reducing that parameter is not a way to make completed work cheaper.